**Let Claude Science run code on this computer, on Linux**

On a Linux computer, **Let Claude Science run code on this computer** runs code directly on the machine inside a sandbox, which limits the files and sites code can reach. Code gets access to your installed software, though your files are less protected than they would be in a virtual machine. The switch needs Claude desktop app version 19.28495 or later and Linux kernel 5.14 or later. On Team and Enterprise plans, an Owner must allow it.